The same beta header was needed whether a developer was creating an agent, configuring a container or running a session in the managed agent harness that Anthropic released on April 8, 2026. All three activities were carried out through the API, and no endpoint was exempt from the requirement. The header was `managed-agents-2026-04-01`, and the beta product it unlocked was Claude Managed Agents.